**`if` needs a companion rule**

`if` makes a Claude Approvals rule apply only while its condition is true. A rule that has it should be paired with a second rule for the same files, one with a `verdict` key and no `if` key, which still applies when the condition is false. With this pair, where `seats` is the number of people required, a pull request that changes more than 50 files takes two people and a smaller one takes one:

```yaml
# in .claude/approvals.yml, under rules
  - purpose: "A large change takes two people."
    paths: ["src/**"]
    if: "pr/files_changed > 50"
    verdict: { claude: comments, seats: 2 }
  - purpose: "Every change takes one person."
    paths: ["src/**"]
    verdict: { claude: comments, seats: 1 }
```